`cache_control` is the marker used for prompt caching in the Claude Messages API. Its place is the last block of the prompt's stable prefix, meaning the opening portion that stays the same from one request to the next. In the JSON fragment below, the stable prefix ends with a shared system text block, so that block carries the marker:

```json
"system": [
  {"type": "text", "text": "<large shared prompt...>", "cache_control": {"type": "ephemeral"}}
],
"messages": [{"role": "user", "content": "Summarize the key points"}]
```